**Who decides when Claude searches the web**

In an application built on the Claude API, the judgment about whether a question would benefit from an internet search is made by Claude automatically. The developer's part is to make searching available on the request. That is done by placing the schema of the built-in web search tool in the call's `tools` array, shown here in Python:

```python
tools = [{"type": "web_search_20250305", "name": "web_search", "max_uses": 5}]
```

The organization's settings console must already have the Web Search tool switched on.